A startup's only backend developer has an application that calls the Claude API on an older model. He wants to move it to the newest Opus and Sonnet, and he had begun gathering notes on what to change in the code and prompts.

The `/claude-api` skill in Claude Code fits this job. Version 2.1.354 (December 21, 2026) updated it for Opus 5.6 and Sonnet 5.6, with guidance on migration and on prompting. He checks with `claude --version` that he has that release or a later one, opens Claude Code in the project, runs `/claude-api`, and describes the move he wants to make.

The same update had the skill offer a one-line install of the `ant` CLI on Linux, WSL and macOS. He develops on a Windows laptop inside WSL, which is one of the three listed platforms.